Claude Sonnet 4.6 and Claude Opus 4.8 were the models Anthropic recommended when it announced, on June 15, 2026, that Claude Sonnet 4 and Claude Opus 4 had been retired. Because requests to the two retired models on the Claude API return an error, applications still calling them need another model ID, and Anthropic named these two models as its recommendation.